**Q: I heard there's a Claude plugin for Zoom development. Does it say anything about logging a Windows app into the Meeting SDK?**

Yes. The Zoom plugin is in Anthropic's knowledge-work-plugins GitHub repository, under `partner-built/zoom-plugin`. It is a Claude plugin for planning, building and debugging Zoom integrations. Its `meeting-sdk` skill includes a guide titled "Authentication Flow Pattern", which describes itself as a complete guide to authenticating with the Zoom Windows SDK using JWT tokens (JSON Web Tokens). The file is `skills/meeting-sdk/windows/examples/authentication-pattern.md` inside the plugin directory. It lists the order of SDK calls, describes the states the app passes through, and gives a complete C++ example that runs from SDK initialization to cleanup.